**`AutoPager` and `AutoPagerAsync` in the Anthropic Java SDK**

`AutoPager` and `AutoPagerAsync` are the shared auto-pagination types of the Anthropic Java SDK (anthropic-sdk-java), and both sit under the `core` package. They became shared classes in version 2.0.0, a breaking release dated 2025-05-22 that also improved some class names. Before that release, code referenced an `AutoPager` class on a specific `*Page` or `*PageAsync` type. The 2.0.0 migration required such code to switch to the shared types in `core`.